After a customer's rebrand, someone at a menu-writing app for restaurant chains deleted the chain's old record on Claude Platform and created a fresh one. Now the chain's own storage won't activate, and each attempt is refused.

The deleted record was the chain's user profile. In Enterprise Frontier Safeguards (EFS), when a bucket's activation is refused after the platform deleted the customer's user profile, the fix is a new registration:

1. Delete the bucket's registration.
2. Register the customer's bucket again, using the chain's current user profile and a new bucket name.
3. Give the chain the new file and commands from **Finish setup**.

The bucket name in step 2 has to be a new one, and the file and commands handed over in step 3 are the new ones, too.